A plant should be able to open a saved copy without thinking about it. For that reason Word (`.docx`) holds customer quotes, supplier RFQ packages, NCRs, escape notifications, 8Ds and trade study memos, while Excel (`.xlsx`) holds cost sheets, bid comparisons, ranked candidates and scrap or downtime lists. Reports and dashboards stay HTML pages following `artifact-style.md`; records keep the format their contract sets. Where people download from a file card (Cowork), the document should be saved as a file. These formats are set in `shared/replies.md` of the Claude for Manufacturing plugin.